A freelance translator uses Claude's desktop app all day on her Mac and has heard that some people receive fixes before she does. She wonders whether she can get them earlier too.

She can. On November 17, 2026, Anthropic announced in the Claude changelog that Claude Desktop users can switch to Latest, an opt-in release channel. A release channel determines which stream of app builds a computer receives. Latest delivers builds more frequently than the Stable channel, so fixes and improvements arrive sooner.

The tradeoff, which Anthropic states directly, is that Latest builds can be less reliable. The translator has to weigh earlier fixes against that risk. If she accepts it, she opens the desktop app's settings and sets the release channel to Latest.